An escalation from a Model Context Protocol (MCP) Working Group or Interest Group begins with the group's Lead, called a Facilitator in Interest Groups. Under SEP-2149 (Final, created 2025-01-15), the Lead first documents the decision, the options considered and the points of disagreement. The Lead then presents the escalation to the Core Maintainer group with a clear ask. Escalations should receive an initial response within 5 business days.